The Clarify plugin, which connects the Clarify CRM (customer relationship management) system to Claude, can create tasks, lists and outbound sequences automatically, according to its Claude marketplace listing. Three of its tools concern lists: `get-lists`, `create-list` and `update-list`. Four concern campaigns: `create-campaign`, `get-campaign`, `list-campaigns` and `update-campaign`.